For working with records in Mitratech TeamConnect, Claude has tools such as `find_contact_identity`, `get_document_content`, `get_record_categories`, `get_record_subresource` and `get_record`. The same toolset contains `change_project_phase`, `create_matter_involved`, `delete_record` and `create_record`. All of these belong to Mitratech Legal, the Claude marketplace plugin that connects Claude to the Mitratech Legal Platform with ARIES™.